You don't have to build the attribution header by hand when calling Claude Models on Google Cloud (Google managed) from an SDK. The platform expects a user profile ID, which ties a request to an end customer, in `anthropic-user-profile-id` and not in the body. Passing the ID in the client's user profile argument makes the client send that header. Use the newest version of the platform's SDK client, which you create with `AnthropicVertex`.